**Why the sandbox profile has no `client_id`**

If the Anthropic SDK in an agent's sandbox expects a refresh token and tries to do its own refreshing, check the profile for a `client_id`, because that field causes the behavior. A sandbox serving one Linked billing customer (Claude Platform OAuth, a Beta Service) holds the access token alone, so its profile carries just a version and an authentication type:

```json
{"version": "1.0", "authentication": {"type": "user_oauth"}}
```

For a profile named `customer`, save this content inside the sandbox's configuration directory at `configs/customer.json`.